A product lead asks Claude, in the middle of an invention screen, to look online and see whether anyone has already built his compression idea. He hopes a clean result will save the cost of a search firm.

It will not, because the invention-intake skill in Anthropic's claude-for-legal ip-legal plugin tells Claude never to do a prior-art search within the skill. A WebSearch for "does this already exist" is only a credibility check, one the user can also run. If Claude sanity-checks novelty on the web, it must say so explicitly, in wording such as "quick web check — the technique was discussed in [X] — this is not a prior-art search, it's context for the screen", and tag the finding `[web — verify]`. The real search is a separate step, and the memo offers to draft the request for outside counsel or a search vendor.